Switching between allow and block is one kind of update to a Claude Tag domain entry, the Bundle rule that either lets Claude's network requests through to named hosts or refuses them. This switch requires more fields than an update that merely changes which requests are matched, such as one that sends a new `match.methods` list. The requirement applies to the Claude Tag API, a beta feature that only Claude Enterprise organizations can use.